**Q: Is the Claude Code cost and ROI webinar for Google Cloud only about reporting, with no setup shown?**

No, it includes configuration. In "How to control costs and show ROI for Claude Code on Google Cloud", an on-demand technical webinar on claude.com, the presenters configure the Claude apps gateway on Google Cloud so that it governs two things: spend and access. The reporting comes second and builds on that setup. The gateway produces data, and the webinar shows how to turn that data into a business case that, in the words of its description, "holds up under scrutiny." The order is gateway configuration first, business case afterward.